The first install of a Claude Enterprise MCP tunnel is removed in the step after its added hosts have moved, unless you removed it early in the certificate option change. Run the removal with the first install's own name and directory. During it, an Owner revokes that install's certificate authority (CA), but only when nothing else uses the CA, since revoking one that is in use makes requests fail.